**What the Receiver's Response Sets in Motion**

Each time Anthropic delivers a Claude Managed Agents webhook, the receiver's answer affects two things: the fate of that event and the standing of the endpoint.

A `2xx` response does more than accept the event. It also resets the window used to detect sustained failure. An endpoint is disabled with `auto-disabled after sustained delivery failures` only when deliveries have failed continuously for a sustained period. Duration is what counts, not the number of failures, so a single troublesome event among successful ones cannot take the endpoint down. Of the three auto-disable triggers this is the only gradual one.

An ordinary failure leads to a retry. Anthropic makes up to three attempts per endpoint per event and waits between them using jittered exponential backoff in the range of 5 to 120 seconds. When the last attempt fails, the event is discarded without being queued and without any notice.

A redirect is treated more severely than an ordinary failure. Redirects are never followed, and a `3xx` disables the endpoint on the first attempt, recording `auto-disabled: endpoint URL returned a redirect (3xx)` in `disabled_reason`. No retry follows, because a response that triggers auto-disable is never retried. The remaining trigger, a URL that resolves to a non-public IP, is equally immediate.

These paths account for two of the three ways an event is lost permanently: its attempts ran out, or it was emitted while the endpoint was disabled. The third has nothing to do with responses, and occurs when nothing was subscribed to the event's type at emission. Since webhooks keep no durable log, code that needs every transition reconciles by listing or fetching the resource.